After repairing a faulty eval grader in round five, a developer tuning a Claude-powered app might rescore only the newest version. That would leave the earlier versions measured by a different standard. All of them need the corrected grader, applied to their stored outputs. Before the new grades replace the old, the two sets are compared to count the cases that changed and to see whether the versions still rank in the same order. This procedure is the re-grade in place that `/claude-api hillclimb` requires for grader disagreement failures.